**Our startup script has always run `claude remote-control --no-sandbox`. After updating, the server exits with code 1. Was something broken?**

The flag was removed on purpose. Both `--sandbox` and `--no-sandbox` had no effect on `claude remote-control`, and Claude Code v2.1.300 removed them from that command. Passing either one after `remote-control` now makes the server exit with code 1 instead of starting:

```text
Error: --sandbox is not supported by claude remote-control. The flag had no effect and was removed. To sandbox sessions, set sandbox.enabled to true in settings.
Error: --no-sandbox is not supported by claude remote-control. The flag had no effect and was removed. Remove it from the command.
```

Delete the flag and run the command again. Check scripts and service definitions written for an earlier version too, since they can still carry one.